Five tools appear on the Claude marketplace listing of a plugin for signing, sending and managing documents. Three have templates in their names: `search_templates`, `create_template` and `load_template`. The remaining two, `send_documents` and `search_documents`, have documents in their names. Together they make up the tool set of the DocuSeal plugin for Claude, which handles e-signatures.